**Troubleshooting: a Claude Enterprise member signs in and sees only their settings page**

*Symptom.* Someone in a Claude Enterprise organization signs in, lands on their settings page, and can't reach any product.

*Likely cause.* Their organization role is Custom, and nothing is granting them permissions. The Custom role has no built-in capabilities. All access comes from custom roles assigned to the member's groups. Two situations leave a Custom member with nothing:

- The member is not in any group.
- The member is in one or more groups, but none of those groups has a custom role assigned.

*A common way it happens.* A new colleague was invited with "Custom" chosen as the role. Owners, Primary Owners, and custom roles with User Management set to "Can manage" are allowed to make that choice in an invitation. After the person joins, group membership is what decides their access, so an invitee who hasn't been placed in a suitable group has no permissions yet.

*Fix.* Check the setup against the recommended order and fill in the missing piece. Custom roles are created first, in Organization settings > Roles. Groups come next, either created in Organization settings > Groups or synced from the identity provider. The custom roles are then assigned to groups, and members are added to those groups. Setting the member's role to Custom comes after that, and enabling per-group features at the organization level is the final step.

For a locked-out member, this usually means adding them to a group that carries a custom role, or assigning a custom role to a group they're already in. Their effective permissions are then set by those memberships and the roles attached to them.